`startShareScreen(canvas)` begins sharing the user's screen in the Zoom Video SDK for Web, and `stopShareScreen()` ends it. The start call takes a `canvas` argument, while the stop call is shown with no arguments. Both live on the media stream, which is available from `client.getMediaStream()` only after `join()` completes, and the partner-built Zoom plugin's guide awaits both.

```javascript
// Start sharing
await stream.startShareScreen(canvas);

// Stop sharing
await stream.stopShareScreen();
```